When someone first tries a tool from a Model Context Protocol (MCP) server that requires OAuth, a browser opens and asks for consent. Claude Code opens it after detecting that authentication is needed, and once the user authorizes, Claude Code keeps the tokens securely and renews them without being asked. This behavior applies to SSE and HTTP servers. The authentication reference in the plugin-dev toolkit's mcp-integration skill describes it under the heading "OAuth (Automatic)" and says Claude Code covers the whole OAuth 2.0 flow.